**Putting a token into a Managed Agents vault from Ruby**

After creating a vault (a credential store in Claude Managed Agents), a developer fills it with the token for an MCP server such as Slack's. The target vault is named positionally, ahead of any keyword: `vault.id` comes first, then a label in `display_name:` and the details in `auth:`. The Ruby method, found in the beta namespace, is `client.beta.vaults.credentials.create`. Below, `auth` is a hash already built with the credential's fields, such as `type: "mcp_oauth"` and `access_token`.

```ruby
client.beta.vaults.credentials.create(vault.id, display_name: "Alice's Slack", auth: auth)
```